**Three kinds of privacy regime, compared**

When it gathers material for a Privacy Impact Assessment (PIA), the pia-generation skill in Anthropic's claude-for-legal privacy-legal plugin sorts legal regimes into three groups and gives Claude a different research task for each applicable one.

| Kind of regime | Examples named | Task for Claude |
|---|---|---|
| Requires an identified lawful basis for processing | GDPR, UK GDPR | Identify the basis for each purpose and cite controlling authority |
| Regulates disclosures | CCPA/CPRA, other US state privacy laws | Check whether any flow looks like a "sale," "share" or other regulated disclosure |
| Sectoral | HIPAA, GLBA, COPPA, FERPA | Research regime-specific basis or disclosure rules |

The first group looks at why data is processed. Each purpose is matched to contract, legitimate interest, consent, legal obligation, vital interests, public task or another basis. Claude also researches the specific requirements, along with any expectations about a balancing test or a consent standard.

The second group looks at where data goes, measured against the statutory definitions currently in force. Third-party advertising is singled out as a recurring trap, and Claude is told to research whether it falls within the regulated category for the regime at hand.

The third group can raise either question, depending on the regime's own rules.

All three share two duties: verifying that the law is current, because statutory definitions and bases are amended often, and flagging uncertainty for an attorney to verify. A matching standard governs the earlier research into what triggers a mandatory assessment. There Claude cites the controlling statute, regulation or regulator guidance with pinpoint references, checks currency, and flags doubt instead of guessing, since new state laws, rulemaking and enforcement guidance move the thresholds and definitions.